**From brief to application: Canopy**

Canopy is the application produced by the agent in anthropics/riv2025-long-horizon-coding-agent-demo, an archived project built for AWS re:Invent 2025. The repository's ONBOARDING.md presents the project as a demonstration of long-horizon agentic software engineering, in which an AI agent carries a multi-hour workflow through infrastructure, backend, frontend, tests and deployment with no human intervention, working with real tools such as Git, CDK, Playwright and DynamoDB.

The agent's instructions live in the `prompts/` directory, which becomes part of the Docker image when the image is built. General material sits at the top level: a base `system_prompt.txt` used for all projects, a `DEBUGGING_GUIDE.md`, and a `FRONTEND_AESTHETICS_GUIDE.md` that covers UI design anti-patterns. Material for this one project sits in `prompts/canopy/`. There, `BUILD_PLAN.md` is the "brief", the full app specification. `EXAMPLE_TEST.txt` gives test patterns to follow, and a second `DEBUGGING_GUIDE.md` and `system_prompt.txt` add Canopy-specific debugging tips and prompt additions.

The result is a serverless monorepo app. Its data lives in Amazon DynamoDB under a single-table design. The backend runs on AWS Lambda with Node.js 20 and API Gateway HTTP API, and esbuild does the bundling by way of the CDK `NodejsFunction`. For shared types, the Zod schemas in the `shared/` package serve as source of truth.

On the frontend, Canopy combines React 18/19, Vite 6/7, Tailwind CSS v4 and React Router v7. Components come from shadcn/ui, Radix UI and lucide-react. Drag and drop relies on @dnd-kit, and charts are drawn with Recharts.